A penetration tester has often seen a fix close one route while the same exploit still works through another. He asks whether the Claude Security plugin for Claude Code records that kind of result.

It does, in the `attack_paths` field of `patches.json`, the fix job's working record. The field lists the attack paths reported by a fresh `scan-researcher`, each as `{kind, text}`. There are three kinds: `opened` means the change itself opened the path, `still_reachable` means the finding's exploit works by another route, and `set_aside` means the path is pre-existing and unrelated to the finding. The `text` is the path in the researcher's words, on one line.

```json
"attack_paths": [
  { "kind": "still_reachable", "text": "GET /thumb?name=../../etc/passwd reaches the same unconfined attachment_path helper through the thumbnail handler" }
]
```

On a `patch_written` unit the field is required, written as `[]` when there are none. Other units include it when any paths were reported.